**Concurrent editing of text and drawings in a Zoom App**

Text editors and whiteboards inside a Zoom meeting involve several participants editing the same text or drawing concurrently. For that case, the Collaborative Apps guide in the Zoom plugin for Claude (part of Anthropic's knowledge-work-plugins repository) recommends combining Y.js with WebRTC, and it rates the approach high in complexity, the highest of its three synchronization options. The guide's name for this conflict-free pattern is CRDT sync.